An events-ticketing company deploys its Claude agents from a GitHub Actions job, and the developer must describe which job is trusted to authenticate. The job runs `ant apply`, the `ant` CLI command (version 1.30.0 or later) that syncs files to Claude API resources, using Workload Identity Federation, where a federation rule is matched against GitHub's identity token.

He should enable the rule for a single workspace, the one recorded in the lockfile `claude-lock.json`. The token exchange then needs no workspace ID.

His job names a GitHub environment, protected with required reviewers and limited to `main`:

```yaml
environment: agents-prod
```

Naming an environment determines the token's `sub` claim, which becomes:

```text
repo:<owner>/<repo>:environment:agents-prod
```

The rule's `subject_prefix` must match that value, with his own owner and repository names filled in.